**Half my source material is photos, not text. Can Claude still hand me clean fields from it?**

Yes. Extracting data from text or images is a core use of structured outputs on the Claude API. The method is to describe the fields you want and let a supported model such as `claude-opus-5-6` fill them in. To get a name and an email address out of a sales email, for example, you describe those two fields, and the answer is JSON containing them. You supply the description as a JSON schema in `output_config.format`, or as a type in your programming language through an SDK helper. Structured outputs also suit sorting content into categories, generating structured reports and formatting API responses.